**Before I run `scripts/deploy-managed-agent.sh` from Claude for Legal, I'd like to know what it does and what goes into one of the templates it deploys.**

Each template sits under `managed-agent-cookbooks/<slug>/` and consists of an `agent.yaml`, depth-1 subagents and steering examples for headless deployment. A template references the same system prompt and skills as its plugin counterpart, so the Claude Managed Agents version and the plugin version draw on one source.

The script itself does four things. It resolves file references, uploads skills, creates leaf-worker subagents and POSTs the orchestrator to `/v1/agents`.